A business signing up for a Claude Team plan may want its invoices to show a name that differs from the name attached to its payment method. The change is for an organization Owner to make, in Organization settings > Billing, at the moment of adding or updating the payment method. There, the Owner should tick the box labeled "Use a different name on invoices".